**Q: If my question concerns one Zoom product, which gets tried first: MCP or the REST and SDK skills?**

It depends on whether MCP covers that product. The MCP availability notes in `zoom-general`, the cross-product routing skill of the partner-built Zoom plugin for Claude (anthropics/knowledge-work-plugins), say that a product-specific request goes to that product's MCP surface first when MCP coverage exists. Where coverage is missing, the REST or SDK skills take over for deterministic implementation. The same skill separately warns against replacing deterministic backend APIs with MCP-only routing, and it describes Zoom-hosted MCP access as evolving.